**One long set of instructions, many requests**

Hundreds of students submit essays to a debate club's feedback site, and each essay travels to Claude with the same lengthy scoring rubric as its system prompt. The developer would like the rubric handled once and reused while only the essays change.

Prompt caching in the Claude API covers this case. For a large system prompt shared across many requests, the breakpoint, a `cache_control` marker that ends the cached prefix, goes on the last system text block:

```json
"system": [
  {"type": "text", "text": "<large shared prompt>", "cache_control": {"type": "ephemeral"}}
]
```

The essays go in `messages`, which render after `system`, so they don't disturb the cached rubric. If the site also defines tools, they render before the system prompt, and this single marker caches tools and system together. The rubric has to stay byte-identical, since any change invalidates the cache from that point onward.